**Questions a budget holder asks about Claude Tag**

**What are we paying for?**
Claude Tag is Claude at work in your Slack channels, holding its own accounts in your tools. A teammate tags Claude as they would a colleague, and Claude Tag picks up the request and sees it through in the thread.

**Which plan do we need?**
You need Team or Enterprise. Individual plans and third-party deployments don't qualify.

**Must anything be funded before it works?**
On a Team plan, yes. Until the organization's usage balance is funded, Claude Tag won't answer in channels.

**How do we cap spending?**
There are two controls: a monthly ceiling for the whole organization and a limit per channel. An Owner manages both on the Usage page, found under Organization settings › Usage, which also breaks spend down by channel.

**Can a channel be made mention-only?**
Yes. The `How Claude participates` choice on each channel's `Configure` page sets Claude Tag to ambient or mention-only. Written instructions are the other control over its behavior.

**What else does an administrator decide?**
Cost and behavior are two of six decisions. The other four are where Claude Tag lives (the paired workspace and its channels), who steers it, what it can touch, and what it remembers. What it can touch means repositories, credentials, connections and plugins, grouped into access bundles scoped to different levels. What it remembers means channel and workspace memory, which you can open, edit and delete. Sorting a new question into one of the six is the place to start answering it.